**We've got long-running conversations on a mix of older Claude models and want to move them all to Claude Fable 5.2. Do we lose the earlier reasoning?**

For the models below, no. Claude Fable 5.2 and Claude Mythos 5.2 read each other's `thinking` blocks, plus those from Claude Opus 5.5, Claude Sonnet 5.5, Claude Haiku 5.5, Claude Fable 5.1, Claude Mythos 5.1, Claude Opus 5, Claude Fable 5, Claude Mythos 5 and earlier Opus, Sonnet and Haiku models. Moving a conversation from any of these onto either 5.2 model is an upgrade that keeps the reasoning. The response field `input_transformations`, which lists dropped blocks, comes back as `[]`. That result was observed on the Claude API with Claude Fable 5.2.